**Q: Provisional mode in vendor-agreement-review: what assumptions, and how is the output marked?**

Saying "provisional" lets the skill, part of the commercial-legal plugin in anthropics/claude-for-legal, run without a configured practice profile. Claude is instructed to review normally with four generic defaults: middle risk appetite, lawyer role, US jurisdiction and no playbook. The reviewer note and every finding block get a `[PROVISIONAL]` tag. A closing note is appended to the output, beginning "That was a generic run against default assumptions," and recommending that you run `/commercial-legal:cold-start-interview` for output calibrated to your own playbook, jurisdiction and risk appetite.